**Q: How long are crm-autopilot's call summaries?**

Three to five lines. The crm-autopilot skill, part of Anthropic's small-business plugin, has Claude keep them that short because the full transcript stays available, while the summary is what actually gets read. The skill's guide holds up a sample in which everything either changes what the business owner does next or explains why the deal might not close. That sample, for a 34-minute Ridgeline call, covers the confirmed scope of six buildings, a budget signal, the objection in the customer's own words, and the next step: Ray sends the proposal by Wednesday, and Dana loops in Priya before they decide.